**When Amazon Bedrock support joined the Python package**

A Python developer tracing when Amazon Bedrock support became part of Anthropic's own library will land on 2024-01-31. On that date the Bedrock SDK was included in anthropic-sdk-python, the Anthropic Python SDK, and the release that did it was numbered 0.14.0. It arrived one day after version 0.13.0 and eight days after version 0.11.0, which had added Google Vertex support on 2024-01-23.